# How to handle an MCP elicitation in Managed Agents on Amazon Bedrock

An elicitation is an MCP server's request for a person to act, such as signing in or giving consent at a link, before the server can finish a tool call. Managed Agents on Amazon Bedrock (beta) reports it as an `agent.mcp_elicitation` event.

The event occurs only when a person created the session and the agent names a gateway that takes the person's token. That person signed in through an identity provider and appears as the `person_actor` in the session's `created_by`. On other sessions, such as one created by a `role_actor`, the tool call ends with an error result.

1. **React on arrival.** `session.status_idle` comes only when all threads are idle, so do not wait for it. The waiting thread's `session.thread_status_idle` has `stop_reason.type` `requires_action`, with the elicitation's id in `stop_reason.event_ids`.
2. **Deduplicate by `id`.** A child thread's elicitation has one copy in each stream, both with the same `id`. Answer once.
3. **Show the request as untrusted.** The MCP server wrote the link and the message. The service checks the link's form and host, which all AWS accounts share, and not the page behind it. Display the whole link and `mcp_server_name`. Render `message` (up to 10,000 characters, possibly empty) as plain text with nothing clickable.
4. **Let the person open it.** Do not fetch the link beforehand. Use a browser view that your application and a model cannot read.
5. **Answer.** Send `user.mcp_elicitation_response` with `mcp_elicitation_id` set to the elicitation's `id`.

The call waits without a time limit or default answer, but terminated and archived sessions accept no events and so no answer.